**Incident review: an approval service that sent the wrong identifier**

*What happened.* A team attached an MCP server to its agent in Claude Managed Agents and granted access through an `mcp_toolset`, with no `permission_policy` set. The first MCP call did not run. The session emitted `session.status_idle` with `stop_reason.type: requires_action` and waited. The team's approval service then replied with a `toolu_` identifier in `tool_use_id`, which is not the value that field takes.

*Why the session paused.* A permission policy controls whether a tool call runs, waits for approval, or is evaluated by the server. The team had only used built-in tools before. The agent toolset (`agent_toolset_20260401`) and custom tools default to `always_allow`, which executes a call automatically. MCP toolsets default to `always_ask`, which holds the session until the client sends a `user.tool_confirmation` event. The team had also assumed that the server would decide for them, but neither toolset kind begins on `auto`; that policy applies only when `{"type": "auto"}` is written into the configuration.

*The fix.* The `tool_use_id` of a confirmation is the ID of the event that triggered the request, and it begins with `sevt_`:

```json
{ "type": "user.tool_confirmation", "tool_use_id": "sevt_abc123", "result": "allow" }
```

*Follow-up changes.* The service had been written with only `agent.tool_use` in mind. A confirmation can equally answer an `agent.mcp_tool_use` or an `agent.custom_tool_use` event, so the service now records event IDs for all three types. It also stopped sending one request per decision, because several confirmations fit in a single `events` request.